Why might the Claude Platform SDK or the `ant` CLI ignore an `org:admin` token that you just exported to manage a Claude Console organization? An API key left in the environment wins over the token. Remove it from that shell, and both clients send the value of `ANTHROPIC_AUTH_TOKEN` on each call, no matter which CLI profile happens to be active. The variable to clear is `ANTHROPIC_API_KEY`:

```bash
unset ANTHROPIC_API_KEY
```